The proxy in a Claude Enterprise MCP tunnel stack accepts callers without authenticating them, so reaching it means reaching your MCP servers. It runs in each pod together with the tunnel client, and the Helm chart uses `gateway` as the name for both the proxy and those pods. The chart includes a NetworkPolicy that blocks all ingress to the pods, but the block applies only where the cluster's network plugin enforces it. Check your plugin.